**QueryEngineTool and ToolMetadata in LlamaIndex**

`QueryEngineTool` wraps a LlamaIndex query engine as a tool, and `ToolMetadata` gives that tool a `name` and a `description`. Both are imported from `llama_index.core.tools`. The Claude Cookbook's SubQuestionQueryEngine recipe (March 1, 2024; Python, Claude Opus 5.5) uses them to hand `SubQuestionQueryEngine` its sources. Below, `lyft_engine` is the query engine over Lyft's 2021 10-K filing.

```python
from llama_index.core.tools import QueryEngineTool, ToolMetadata

QueryEngineTool(
    query_engine=lyft_engine,
    metadata=ToolMetadata(
        name="lyft_10k", description="Provides information about Lyft financials for year 2021"
    ),
)
```